**`BetaModelInfo`**

`BetaModelInfo` is the object type that fills the `data` array returned by the Claude API's beta List Models endpoint, `GET /v1/models`. Each one has `type`, which is always `"model"`, a unique `id`, and a human-readable `display_name`. It also carries two token fields: `max_input_tokens`, the maximum input context window size in tokens, and `max_tokens`, the largest value the model allows for the `max_tokens` parameter. Either token field may be `null`.